Two cousins, a nurse in Miami and a translator in Dublin, both had Claude Pro subscriptions and wanted to earn a free stretch of the Max plan by inviting relatives. The Claude 4 Invite Contest offered that chance, but location decided which cousin could enter. The referral contest was limited to existing Claude users aged 18 or older in these countries or regions: the United States (excluding Florida, New York and Rhode Island), Argentina, Austria, Barbados, Bermuda, France, Germany, Ireland, Japan, Latvia, New Zealand, Serbia, South Africa, South Korea, Switzerland and the United Kingdom. The translator in Ireland was eligible. The nurse was not, because Florida was one of the three excluded US states, even though her Pro plan met the plan requirement.